**Keeping PR Steward off new pull requests**

To prevent PR Steward from picking up further pull requests, decide the scope first. One author's work is excluded by entering their GitHub username under **Excluded users**. A single repository opts out when **Steward** is set to **Off** after clicking **Edit** next to it. The **Steward** switch handles the entire Claude organization. Expect work in progress to linger: pull requests already labeled `claude-pr-steward-watching` still get attention for a while, possibly about a week in the single-author case. All three controls live at **Organization settings > Claude Ship**.